`{type: "limit", max_list_cost: {amount, currency}}` is the shape of the `budget` that a Claude Managed Agents deployment accepts (beta header `managed-agents-2026-04-01`), identical to a session budget. `amount` is a string in cents, and `USD` is the only currency, so the example below means $5. Whenever the deployment's schedule fires, the cap is copied onto the new session, which from then on acts like any other budgeted session.

```json
"budget": {
  "type": "limit",
  "max_list_cost": {"amount": "500", "currency": "USD"}
}
```